**Q: I run engineering at a company with a very old stack, and honestly it takes us forever to find anyone who can work on it. I've been telling leadership that our hiring trouble is itself a reason to modernize. Am I right to count it?**

Yes. Anthropic's Code Modernization Playbook names the challenge of hiring and onboarding engineers for legacy technologies as a signal to weigh when assessing readiness for modernization. It describes two conditions: recruiting takes months, and new hires require extensive training on obsolete languages. When both hold, the playbook says, the cost of maintaining the status quo often exceeds the modernization investment. Its wording is "often," so the claim describes a common outcome rather than a certain one.